Some tools on an MCP app server exist only for the widget, such as a geometry or image fetcher that the widget reaches through `callServerTool`. Setting `visibility: ["app"]` under the tool's `_meta.ui` keeps such a helper out of Claude's tool list. Telling the host which `ui://` resource to render for a tool's results is a separate job, handled by `resourceUri`. Both keys belong on the tool rather than on the resource, according to the `build-mcp-app` skill in Anthropic's `mcp-server-dev` plugin.